A youth-soccer league platform turns match statistics into written recaps with Claude, and parents only read the results. While preparing to offer leagues zero data retention (ZDR), a developer stalls: should there be one profile per league or fewer, and does traffic need splitting?

These answers come from Anthropic, not from guesswork. For a product whose end users (people outside the company who use it) can't direct or prompt the model, the company asks its Anthropic account team:

- how the ZDR eligibility check applies,
- how to separate traffic,
- how many user profiles it needs.

The developer also classifies each offering in the product. If the account team confirms that the platform has only non-promptable offerings, the **Platform Zero Data Retention terms** aren't needed for those offerings, and the three questions above should still be asked.